Marta maintains a logistics API and keeps a personal set of commands that Claude may run without asking. Her team now commits its own set to the repository, and she starts copying her rules into the team's file, worried that the team's set will replace hers.

The copying is unnecessary. When a list key such as `permissions.allow` appears in more than one Claude Code settings file, Claude Code combines the lists instead of choosing one. Her entries in `~/.claude/settings.json` and the team's entries in `.claude/settings.json` both apply, because each file can add entries without removing another file's. The team's `allow` rules take effect once she trusts the folder.

Four keys that hold model lists or per-model entries are exceptions with their own rules: `fallbackModel`, `modelPicker`, `availableModels`, and `modelSettings`.